A build engineer runs Claude Code from a script and parses its streamed output. One night her log shows the same line about credits on every turn, and she suspects a duplicate-message bug in her parser.

The parser is fine. Her script uses non-interactive mode with `--output-format stream-json` and has fast mode on, the faster configuration with a higher cost per token. When usage credits run out there, or through the Agent SDK, Claude Code emits the text "Fast mode disabled · Out of usage credits" on the message stream as a `system` message with subtype `notification`. It arrives once per turn for as long as the credits are out.

Despite the wording, fast mode stays on in these session types; an interactive session turns it off instead. Each rejected fast mode request is retried at standard speed and pricing with no cooldown, so the job keeps running.